**Design note: who controls the key and where its use is logged under Claude CMEK**

*Scope.* This note covers customer-managed encryption keys (CMEK), a feature for eligible organizations on Claude Enterprise plans and the Claude Platform. With CMEK, Anthropic encrypts certain data in Claude using a key that the customer organization has provisioned.

*Where the key is provisioned.* The organization sets up the key in its own Azure Key Vault, Google Cloud KMS, or AWS KMS. These are key services from the organization's cloud provider, so provisioning happens on the customer's side.

*Who controls it.* Full control of the key stays with the organization. Anthropic's role is to use the key for encryption, and that use does not transfer control.

*Where its use is recorded.* Each operation that Anthropic carries out with the key appears in the audit logs of the organization's cloud provider. The record covers every such operation.

| Question | Answer under CMEK |
|---|---|
| Who provisions the key? | The organization |
| In which service? | Its own AWS KMS, Google Cloud KMS, or Azure Key Vault |
| Who encrypts Claude data with it? | Anthropic |
| Who keeps full control of the key? | The organization |
| Where are Anthropic's key operations logged? | The organization's cloud provider audit logs |

*Example.* A company provisions its key in Google Cloud KMS and enables CMEK. Anthropic uses that key to encrypt the covered Claude data. To see what Anthropic has done with the key, the company looks in its Google Cloud audit logs.